**A Claude Security skill that sets `disable-model-invocation`**

The setting below appears in the front matter (the header fields at the top of a SKILL.md file) of one of the Claude Security plugin's skills for Claude Code:

```yaml
disable-model-invocation: true
```

It follows the `name` and `description` fields, and it belongs to the skill whose job is to write the `claude-security` command to `~/.local/bin` so that a scan can be run by name from the shell. That skill is `install-cli`, found at `plugins/claude-security/skills/install-cli/SKILL.md` in anthropics/claude-plugins-official.